**Q: New admin here. PagerDuty has a few kinds of keys. Which one do I generate for Claude Tag?**

Generate a general-access API key in PagerDuty and make it read-only. That key goes into the "Claude's API key" field when you add the PagerDuty connector to Claude Tag, and with it Claude can read incidents and on-call schedules.

You need the PagerDuty Admin or Account Owner role to create a general-access key. PagerDuty explains the steps in its own guide at https://support.pagerduty.com/main/docs/api-access-keys#generate-a-general-access-rest-api-key. A read-write key is also possible, but it lets Claude acknowledge and resolve incidents, so that option should be limited to a private incident channel.